A 3D-printing service draws a timeline for every file check that its agent performs. Some timelines have a result but no moment at which work began. The backend posts the request first and subscribes to updates a fraction of a second later.

On Claude Managed Agents (beta), the SSE stream does not replay current state or historical events. Status transitions can be fast, so an event such as `session.status_running` may be emitted in the interval between sending a message and opening the stream. It then never arrives on that stream. To fill in the broken timelines, list the session's events with `GET /v1/sessions/{id}/events`, or in the Python SDK:

```python
history = client.beta.sessions.events.list(
    session_id=session_id,
)
```

To stop new gaps from forming, reverse the order in the backend: open `GET /v1/sessions/{id}/events/stream`, and send the `user.message` afterward.